**Q: I'm writing my own thin HTTP wrapper for the Claude API. Which Anthropic-specific headers does the call that adds a resource to a session take, and what are their types?**

The beta Add Session Resource endpoint (`POST /v1/sessions/{session_id}/resources`) defines three headers, and each one is marked optional:

- `anthropic-version` is a string.
- `anthropic-beta` is an array of `AnthropicBeta` values.
- `anthropic-workspace-id` is a string.

For your wrapper, model `anthropic-beta` as a list and the other two as plain strings. Anthropic's example requests fill in `anthropic-version: 2026-10-21` and `anthropic-beta: managed-agents-2026-04-01`. The example for Claude Platform on AWS is the one that also sets `anthropic-workspace-id`, using the value of `$ANTHROPIC_AWS_WORKSPACE_ID`.